**Continuing the conversation after a tool has run**

To get Claude's answer after a calculation, the application resends the exchange so far. First comes the user's question, next Claude's earlier content (which includes its tool request) under the `assistant` role, and last the tool output in a `user` message. The tool list accompanies the request once more. The April 3, 2024 Claude Cookbook calculator recipe does this in Python with a second call to `client.messages.create`, where `MODEL_NAME` holds `claude-opus-4-1`:

```python
response = client.messages.create(
    model=MODEL_NAME,
    max_tokens=4096,
    messages=[
        {"role": "user", "content": user_message},
        {"role": "assistant", "content": message.content},
        {
            "role": "user",
            "content": [
                {
                    "type": "tool_result",
                    "tool_use_id": tool_use.id,
                    "content": tool_result,
                }
            ],
        },
    ],
    tools=tools,
)
```